**Q: If my verifier agent can't get an exploit to work, I can close that finding as a false positive, correct?**

No. Anthropic's guide "Using LLMs to secure source code" says the evidence runs in only one direction. If a proof of concept (PoC) works, you can conclude the finding is exploitable. Failure to produce a working PoC is not proof of a false positive.

The recommendation to use PoCs at this stage also carries a condition: if you can sufficiently reproduce your production environment in a sandbox, prompt the verifier agent, which independently checks reported vulnerabilities, to build and execute a reproducible PoC. A success confirms the finding, while a failure does not rule it out.